Custom tools are a capability that separates the two kinds of ready-made self-hosted worker for Claude Managed Agents (beta). The SDK workers, available in Python, TypeScript and Go, support them. The `ant` CLI worker does not. A worker here means the process you deploy to claim work for your sessions, so check for custom tools in the agent before you settle on the CLI.